To predict which requests a rule will catch, a museum's web developer is writing a small local checker for the access rules that Claude follows. She needs to know how the conditions combine.

The rules are domain entries in the Claude Tag API, a beta available only to Claude Enterprise organizations. An entry's `match` object accepts four lists: `hosts`, `ports`, `methods` and `path_patterns`. A request matches when it fits at least one item in every list. Only `hosts` is required; the others have defaults.

```json
{
  "match": {
    "hosts": ["collection.example.com", "tickets.example.com"],
    "ports": [443],
    "methods": ["GET", "HEAD"],
    "path_patterns": null
  },
  "action": {"type": "allow"}
}
```

Here a `HEAD` to either host on port 443 matches on any path, since `null` for `path_patterns` means every path. A `POST` to the same hosts doesn't match this entry.